**Direction of `agent.thread_message_sent` and `agent.thread_message_received`**

In Claude Managed Agents (beta) multiagent sessions, "sent" and "received" in these event names are relative to the thread whose stream carries the event. They are not relative to the coordinator. One delegated task therefore appears under two names: `agent.thread_message_sent` on the primary stream, which is the coordinator's, and `agent.thread_message_received` on the child thread's own stream. A handler that reads `agent.thread_message_received` as "a subagent finished" is wrong once it is applied to a child stream.